**Q: I saw "claim-chart" in the litigation-legal plugin and assumed it only does patents. I mostly handle civil disputes and need timelines and element analysis. Anything for me?**

The command is broader than patents. In Anthropic's litigation-legal plugin (anthropics/claude-for-legal), it builds or reviews an element chart with gap detection in either of two forms: a patent claim chart (infringement, invalidity or review) or a civil element chart for any cause of action or defense. Timelines have their own command.

```
/litigation-legal:claim-chart
/litigation-legal:chronology [slug]
```

The chronology command builds or updates a matter's chronology from declared document sources and uploads, and tags it by significance according to the matter's theory.